Before renaming a function in an inherited codebase, Kwame wants Claude Code to find where it is defined and every place that uses it. Plain text search keeps turning up comments and unrelated functions with similar names, and he has been sorting through the matches by hand.

What fits is the LSP tool in Claude Code. LSP stands for Language Server Protocol, and Claude Code 2.0.74, released December 19, 2025, added the tool for code intelligence features like go-to-definition, find references and hover documentation. Go-to-definition answers where Kwame's function is defined, find references answers where it is used, and hover documentation supplies the documentation for a symbol. The tool arrived in 2.0.74, so he should run `claude --version` and make sure his installation is at least that version.